**Worked example: a sales chart that outlives its container**

A Python script asks Claude Opus 5.6 to produce a chart with the code execution tool, a feature that runs Claude's code in a server-side sandbox container.

```python
import anthropic

client = anthropic.Anthropic()

response = client.messages.create(
    model="claude-opus-5-6",
    max_tokens=4096,
    messages=[
        {
            "role": "user",
            "content": "Plot monthly sales of 12, 18 and 25 units and save the chart to a file",
        }
    ],
    tools=[{"type": "code_execution_20250825", "name": "code_execution"}],
)
```

The request names `code_execution_20250825`, so Bash commands and file operations are available for the job. The legacy `code_execution_20250522` version offered Python alone.

Two kinds of data can come out of a request like this one, and each follows its own clock.

1. Whatever the container processes is retained for up to 30 days. That covers execution artifacts, any files you uploaded, and outputs.
2. A file that code execution creates in the Files API, the service for uploading and downloading files, has no such limit. It stays until you delete it.

Suppose a colleague asks for the chart two months later. The container's retention period has passed, but if the chart was created in the Files API and nobody deleted it, you can still fetch it. The endpoint is `GET /v1/files/{file_id}/content`, which the Python SDK exposes as `client.files.download()`. From a terminal, the CLI command `ant files download` does the same retrieval. When the chart is no longer wanted, removing it from the Files API is your job.